Tradeoff levers are the four Claude API cost controls that buy savings with intelligence: budgets, effort, model choice and multi-model architectures. Each one changes what the model can do, and overshooting on any of them costs output quality. Their place in a cost effort is therefore last, after the free wins, which are the quality-preserving levers of prompt caching, input-token hygiene, loop hygiene, output-token hygiene and batch processing. The free wins never touch the quality that an overshot tradeoff loses.